**Conversion errors in the Claude Java SDK**

A conversion error in the Claude Java SDK occurs when a structured outputs JSON response can't be converted into an instance of the target Java class. To help with diagnosis, the error message contains the JSON response itself. If that JSON might hold sensitive information, either avoid logging it directly or make sure that sensitive details are redacted from the error message.